The owner of a small catering company has a supplier contract in front of him and cannot tell which parts could hurt him later. He also does not know whether it is serious enough to bring to a lawyer.

The LegalZoom connector for Claude addresses both questions. According to its Claude marketplace listing, connecting to LegalZoom provides real-time scans of legal documents to identify critical risks and important clauses. The connector also advises on when to engage an attorney, which speaks to his second worry. It lets users share notes in advance as well. The listing says that the scan, the advice on engaging an attorney and the sharing of notes all happen within one workflow.